Only one key service is listed for all three of Claude Platform, Claude Enterprise, and Claude Models on Google Cloud (Anthropic managed) when an organization sets up customer-managed encryption keys (CMEK). CMEK means that the organization creates its own key and Anthropic encrypts certain data at rest with it. Claude Models on Google Cloud (Anthropic managed) takes its keys from this service, which is Google Cloud KMS.